**Q: If everything has to live inside the plugin folder, can I just symlink my shared files in, or pull them in as a Git submodule? This is for the Claude plugin directory.**

Not for anything the plugin loads. The directory requires those entries to be committed as regular files and folders. Symbolic links, Git submodules, and Git LFS pointer files don't qualify.

The result in the developer portal's validation report depends on where the entry sits. Where the plugin loads it, the finding blocks submission until you fix it and validate again. Elsewhere, the same kind of entry raises only a warning, and you can submit without fixing it. Replace each link, submodule, or pointer that the plugin loads with the real content, committed inside the folder that contains `.claude-plugin/plugin.json`.